**Did the 2025 MCP enum changes break existing schemas?**

Existing enum schemas that used `enumNames` for display titles stayed supported when the Model Context Protocol (MCP) enum design was revised, because the changes to `EnumSchema` were presented as minor and non-breaking. The older form was kept with support "for now", and formal deprecation was postponed until a proper deprecation strategy existed in MCP. SEP-1330, created on 2025-08-11, set out this arrangement and named the retained form "Legacy". That text does not track what happened after finalization; the MCP changelog and current specification do.